While adapting a Claude example for her policy blog, Ingrid noticed a field in the printed result that she could not find among the declared fields. The output held an opposing argument to the article, yet the field definitions covered only author, topics, summary and two scores.

She was reading the `print_summary` tool from the April 2024 Claude Cookbook recipe on JSON extraction with tool use, written in Python. In that tool's `input_schema`, `counterpoint` is named as required but has no entry under `properties`:

```python
"required": ["author", "topics", "summary", "coherence", "persuasion", "counterpoint"],
```

The sample output from `claude-haiku-5-5` nevertheless included a `counterpoint` string, which set out objections to the article's argument. That is the result of one sample run. If Ingrid copies the tool as published, her schema will likewise require `counterpoint` while giving it no declared `type` or `description`.